# The deployment run record

In the Claude API's Managed Agents beta, calling Run Deployment Now (`POST /v1/deployments/{deployment_id}/run`) returns a `BetaManagedAgentsDeploymentRun`. This object is a persistent, append-only record that covers a single execution of a deployment. Its scope is narrow: it notes whether creating the session succeeded or failed, and it does no tracking of the session's lifecycle.

Anthropic's example 200 response shows the shape:

```json
{
  "id": "id",
  "agent": {
    "id": "agent_011CZkYqphY8vELVzwCUpqiQ",
    "type": "agent",
    "version": 1
  },
  "created_at": "2019-12-27T18:11:19.117Z",
  "deployment_id": "deployment_id",
  "error": {
    "message": "message",
    "type": "environment_archived_error"
  },
  "session_id": "session_id",
  "trigger_context": {
    "scheduled_at": "2019-12-27T18:11:19.117Z",
    "type": "schedule"
  },
  "type": "deployment_run"
}
```

Eight top-level fields appear: `id`, `agent`, `created_at`, `deployment_id`, `error`, `session_id`, `trigger_context` and `type`. The top-level `type` reads `"deployment_run"`.

Three of the eight are nested objects, and each of those has a `type` of its own:

- **`agent`** holds an agent `id` (here `agent_011CZkYqphY8vELVzwCUpqiQ`), the `type` value `"agent"`, and a `version` given as a number, 1 in this example.
- **`error`** pairs a `message` with an error `type`. The example uses `"environment_archived_error"`.
- **`trigger_context`** has `type` set to `"schedule"` in the example and carries a timestamp in `scheduled_at`.

Since `type` occurs at four places in this response, code that parses it has to distinguish the top-level value from `agent.type`, `error.type` and `trigger_context.type`.